To avoid downtime while changing a tunnel's CA certificate, retire the old certificate last. On Claude Platform's MCP tunnels, in research preview, you first register the replacement while the current certificate is still active. Next comes a redeploy of your proxy with the new key pair, followed by a check that traffic is flowing. Only then do you go to the old certificate's row on the tunnel's detail page in the Claude Console and click **Revoke**. Its row does not disappear; it stays listed with a **Revoked** badge.